A reader of a Claude API cost report should be able to tell measured numbers from estimated ones. For that reason the form in which a potential saving is quoted follows the evidence: usage and cost reports, application logs or a bill total, or only a reading of the code. Each saving is sized ahead of any code change, which gives the candidate changes an order. This sizing and ordering step is known as ranking the levers.